**A pairing session: enabling EFS on a busy linked workspace**

Two engineers at a platform built on Claude are about to turn on Enterprise Frontier Safeguards (EFS) in a linked workspace, meaning a workspace tied to one customer's user profile. The customer holds its own bucket and uses a key.

**Priya:** Can I start writing the Admin API call?

**Tom:** Read first. We check what turning on EFS changes, and since this workspace carries traffic, we also check when and where Access Transparency turns on.

**Priya:** Done. My plan is to attach the bucket, confirm it worked, and then turn off Anthropic Human Review.

**Tom:** Merge those. Attaching the bucket and turning off Anthropic Human Review go in the same request.

**Priya:** The request has `safeguards_storage` and `transcripts_storage`. Should transcripts get a second bucket?

**Tom:** No, both fields point at the same bucket. Our service is in Go, so they're `SafeguardsStorage` and `TranscriptsStorage`, as in C#. Java and PHP use `safeguardsStorage` and `transcriptsStorage`.

**Priya:** Does the key have to be in that request too?

**Tom:** It can be, or it can go in a later one. Either way, nothing is sent through the workspace until the key is attached. That includes the smoke test you were going to run.

**Priya:** What if the attach request comes back with `baa_confirmation_required`?

**Tom:** Then we stop working on this workspace and create a new linked workspace in the Claude Console. The other case that needs a new one is Legacy zero data retention, or Legacy ZDR. EFS can't be turned on in a workspace that's on it, so we'd create a new linked workspace and move the customer's traffic over.